A computer use agent that ran Claude Opus 5.5 on Amazon Bedrock with `computer_20251124` worked at the model's launch on September 22, 2026. The same tool, sent to Claude Opus 5.5 on the Claude API or on Claude Models on Google Cloud (Google managed), drew a 400 error. Before pointing such an agent at either of those two platforms, replace the older tool with the toolset they required: `computer_toolset_20260801`.